**My validation assumes every external key ID from the Claude API starts with `ekey_`. Is that safe?**

Not on every platform. The `id` of an external key config, as returned by the beta Create External Key endpoint (`POST /v1/organizations/external_keys`), is a string that is normally a tagged ID with the `ekey_` prefix, such as `ekey_01SDCCSbTxrXDpWc1phhtcfK`. The exception is Claude Platform on AWS, where the identifier can be the ARN of an AWS KMS key, a value shaped like this:

```
arn:aws:kms:us-east-1:111122223333:key/abcd1234-5678-90ab-cdef-000011112222
```

A strict prefix check would reject that form. If your code also runs against Claude Platform on AWS, accept both kinds of identifier.